Because the people who review a business on Google and those who review it on Yelp are separate populations, their scores are reported side by side with no blended average. A Google rating of 4.3 (34 reviews) and a Yelp rating of 4.0 (11 visible reviews) each stand on their own. That is how the two numbers are handled for the sample company Okonkwo Mechanical in the worked example of review-reputation, a skill in Anthropic's small-business plugin.